With twenty citations in a draft and an hour before a meeting, a senior privacy reviewer needs to know which references to check first.

Drafts from the pia-generation skill in Anthropic's claude-for-legal privacy-legal plugin are meant to make that visible. The skill tells Claude to tag every citation in a Privacy Impact Assessment (PIA) with where it came from:

- `[Westlaw]`, `[regulator site]` or the MCP tool name for citations retrieved from a legal research connector
- `[web search — verify]` for web-search citations
- `[model knowledge — verify]` for citations recalled from training data
- `[user provided]` for citations the user supplied

According to the skill, citations tagged `verify` carry higher fabrication risk and should be checked first, so her hour starts with those. The skill also says never to strip or collapse the tags, which keeps each citation's origin attached to it.